**When a colleague has already answered a lead**

A colleague may have answered an inquiry twenty minutes earlier without that showing in an automated tool's own log. An automated reply arriving below theirs makes the business look disorganized and undercuts the colleague who did the work. The fix is to look at the thread first: where someone from the business has replied, no further reply goes out, and the inquiry is simply mentioned in the owner's digest of incoming leads. This rule for Claude belongs to the speed-to-lead skill, which ships in Anthropic's Small Business plugin.